The shell, and not a file, is where a developer puts the tunnel token when following the quickstart for MCP tunnels, Claude Platform's research preview for reaching private MCP servers. A bash user on macOS or Linux runs `export TUNNEL_TOKEN='eyJ...'`, and a Windows PowerShell user runs `$env:TUNNEL_TOKEN = "eyJ..."`, substituting the token copied from the Claude Console. In the Compose file, the `cloudflared` service then names the variable alone, as `- TUNNEL_TOKEN` in its `environment` list.